**Tools and hooks in the Claude Agent SDK (Python): who triggers them**

A tool in the Claude Agent SDK is a capability that the model triggers itself, mid-turn, whenever it decides that the call is useful. A hook is a Python callback that the SDK triggers on fixed lifecycle events, with no decision from the model. In the Agent SDK workshop's guided demo, the model chooses when to call the `save_memory` tool, while the SDK runs the memory hook each time a user message is about to be sent, because the hook is registered on that event:

```python
hooks = {"UserPromptSubmit": [memory_hook]}
```